# Lab exercise: observe and stop a first workflow run in Claude Managed Agents

**Goal.** See what an agent launches with dynamic workflows, then halt it. A workflow is an agent-written program that runs many agents. A workflow run is one execution, and phases are its named stages.

**Platform.** Workflow runs are beta (header `managed-agents-2026-04-01`) on the Claude API, Claude Platform on AWS, and Claude Models on Google Cloud (Anthropic managed).

**Model.** Any supported model will do:

| Family | Model IDs |
|---|---|
| Fable | `claude-fable-5-2`, `claude-fable-5-1`, `claude-fable-5` |
| Mythos | `claude-mythos-5-2`, `claude-mythos-5-1`, `claude-mythos-5`, `claude-mythos-preview` |
| Opus | `claude-opus-5-6`, `claude-opus-5-5`, `claude-opus-5`, `claude-opus-4-8`, `claude-opus-4-7`, `claude-opus-4-6`, `claude-opus-4-5-20251101` |
| Sonnet | `claude-sonnet-5-6`, `claude-sonnet-5-5`, `claude-sonnet-5`, `claude-sonnet-4-6` |
| Haiku | `claude-haiku-5-5`, `claude-haiku-4-5-20251001` |

**Procedure**

1. With dynamic workflows turned on for the agent, ask it to review a set of sample contracts in a workflow run.
2. On the session's event stream, read `workflow_run.created` and record the name, description and phases it shows.
3. Compare them with this reference shape: three agents work concurrently in "Read the contracts," and the program passes their results to one agent in "Reconcile the findings." A mismatch is not an error, because each workflow has its own phases and agents.
4. Ask the agent to stop the run. The same request stops a run that began without your approval.

**Cleanup.** Sessions are stateful resources, and their transcripts remain until you delete them. Workflow runs are not eligible for zero data retention (ZDR), except for self-hosted Managed Agents under Legacy ZDR.